# Troubleshooting sign-in for Claude for Microsoft 365

These entries cover the Claude add-in for Excel, PowerPoint, Word, and Outlook when it is managed from the Enterprise Admin Console. "Microsoft sign-in" means connecting to Foundry or a gateway with the work account signed in to Office.

## "Log in" doesn't appear

A manifest made for a third-party platform can hide the button. Replace it. Deploy from Microsoft AppSource, or use the manifest file for Excel, PowerPoint, Word, or Outlook when AppSource isn't possible. An Outlook deployment also needs Microsoft Graph admin consent.

## The connection form appears and a message isn't sent

If Microsoft sign-in is in use, check whether the gateway takes an ID token. An ID token lasts about an hour, and Office can go on returning it past its expiry. The add-in waits up to 30 minutes for a fresh one. Anyone who opens the add-in or sends a message during that wait sees the connection form and may be unable to connect until Office issues a new token. Ask the member to keep the add-in open, because the unsent text is usually back in the message box after they connect. Switch the gateway to an access token if you can.

## Some members have to enter a token or key

Microsoft sign-in depends on Office itself signing in for the add-in. It can't be relied on in Excel, PowerPoint, or Word on the web, or in versions of Office that don't support nested app authentication. In those places the member enters a gateway token or Foundry key in the form, and that credential doesn't renew. When the gateway or Foundry resource accepts nothing but Microsoft Entra tokens, these members have no lasting way to connect.